**All 12 patterns, whichever tier runs**

No model tier gets a shortened list of verifier patterns: Haiku, Sonnet and Opus each go through all twelve. On Haiku the list works as a checklist that supplies structure the model can follow, on Sonnet the whole set is swept, and on Opus every pattern is handed to a separate agent devoted to it. This step is called the pattern sweep, and it is one of the tier-scaled defaults of math-olympiad, the Claude Code plugin for adversarially verified competition math.